**Q: Two of us take turns on one PC. If my colleague signs in to Office after me, will she see my Claude for M365 conversations?**

Normally she won't. When a different person signs in to Office on that device, Claude for M365 lists that person's own conversations and leaves out the previous user's.

There is one exception. In third-party platform deployments with no Claude account, the identity behind chat history comes from the Microsoft Entra ID sign-in in Office. Where Office doesn't supply that sign-in, both of you can resolve to the same identity and share one history list. Office builds without nested app authentication support cannot supply it, and other builds sometimes fail to.